**Design review: a competitor-tracking assistant on the Claude Messages API**

The proposal describes an assistant that writes weekly product briefings. Reviewers raised four points.

1. **Sources.** The draft pastes hits from the team's internal index as plain text. Sending them as search result content blocks, each carrying a source and a title, lets Claude cite them just as it cites web search results. For public material, two server tools apply: web search for current information, and web fetch for the full content of pages and PDF documents at given URLs. Web domain restrictions, lists of allowed or blocked domains, bound both tools. Dynamic filtering has Claude write and run code that trims results before they reach the context window.

2. **Continuity.** Each briefing should know what last week's covered. The memory tool lets Claude store and read information across conversations in a directory of memory files. With the SDK memory tool helpers handling the interface and tool-use loop, the team writes only the storage.

3. **Visibility.** Analysts want signs of activity during long runs. Thinking titles are brief status lines streamed while Claude thinks. Progress updates are short notes between tool calls, returned as text, with the reasoning kept hidden.

4. **Cost.** Token counting gives a message's size before sending. A task budget informs Claude of the tokens available for the full agentic loop, so that it plans and finishes before running out. It should not be confused with a session budget, which is a hard US-dollar limit on one session at public list prices. For the long style guide, explicit cache breakpoints, meaning `cache_control` set on individual content blocks, select precisely what prompt caching holds.